The Microsoft 365 connector for Claude Desktop gives Claude access to mail and documents through the customer's own Entra app. It includes tenant allowlisting. Support for GCC High/DoD endpoints was in beta as of Anthropic's June 22, 2026 announcement about Claude Desktop on AWS, Google Cloud, and Microsoft Foundry.